An accounts payable clerk opens an invoice from the supplier that won on price and finds freight billed on top. The losing bidder, it turns out, had included shipping to the plant. She asks how the buyers could have caught it.

The bid-comparability reference in the Claude for Manufacturing plugin's supplier-quote-request skill says the quote request should state the commercial basis that all bids must assume, rather than let each supplier assume its own. It names the Incoterms (standard trade delivery terms) or freight basis, packaging, and payment terms.

Without that, the reference warns, one bid is delivered and another is ex-works, priced for collection at the supplier's site, and "the difference is invisible until the invoice." The buyers' fix is to write those terms into the request so every supplier prices against the same ones.